A new investigator opens her first referral packet and is puzzled. The billing pattern looks damning, yet the document never accuses the provider outright. She asks a colleague whether the wording is a mistake.

It is deliberate. The fraud-detection skill in Anthropic's anthropics/healthcare repository frames its output as "indicators consistent with [scheme]," not "fraud," where the bracket stands for the billing scheme in question. The skill's reasoning is that a pattern match in claims data doesn't establish intent. Whether a provider meant to deceive is a downstream investigative or legal determination, made after the screening. The skill calls this phrasing standard SIU language, referring to the payer's investigation team, and it is the framing that the skill's renderers use. Her packet therefore reports what the claims match, and the question of intent stays open for the investigation that follows.